`claude_tag_metrics.active_day_count` is 1 on a day the user was active in Claude Tag in Slack, and 0 otherwise. It is part of List User Activity (`GET /v1/organizations/analytics/users`; Claude Enterprise plan; `read:analytics` scope) and covers users who have linked a Claude account. In date-range mode, the value is summed over the window, so it gives the number of active days. On rows grouped with `group_by[]`, it is the total of each member's active days. The field can also be null.